Interrupting a running agent, steering it in a new direction, sending it events and reading its responses as they stream are all things an application can do mid-session in Claude Managed Agents (beta). The same channel delivers events such as `agent.custom_tool_use`, emitted for a custom tool call, and `session.status_idle`, emitted when a call is still waiting and the session has nothing else to do. This channel is the session event stream.